An `anthropic_beta_environment` block tells the Anthropic Terraform provider (beta) where a Claude Managed Agents agent's tools run, namely an isolated cloud container. Its arguments include `name`, `description` and `config`:

```hcl
resource "anthropic_beta_environment" "sandbox" {
  name        = "quickstart"
  description = "Cloud sandbox for the quickstart agent."

  config = {
    cloud = {
      networking = {
        limited = {
          allow_package_managers = true
        }
      }
    }
  }
}
```

This `config` selects limited networking with package managers allowed. The container can then reach package registries and code hosts, and nothing else.